**Q: I already run my custom tools with `asyncio.gather`. Can I do the same when Claude returns several computer use or browser use calls?**

Not for those two. The Claude API generally lets you pick how to execute multiple tool calls from one turn, but the computer use tool and the browser use tool have tighter rules. When Claude returns several of their member tool calls in a single turn, which is called a batch action, you must:

- Execute the calls sequentially, in the order they appear in the response.
- Stop as soon as one fails.
- Return, for each call you skipped, the exact text that the tool defines.

The last point means you don't write your own explanation for skipped calls here. Each of the two tools specifies its own wording.